`anthropic-user-profile-id` and `billing_policy` do separate jobs when an app's operator service account (the non-human account that can bill linked customers) sends a Linked billing request on the Claude API. The header names the customer's user profile:

```
anthropic-user-profile-id: <the linked customer's user profile>
```

The `billing_policy` body field settles who pays. With the header alone and no `billing_policy`, the developer pays. One exception applies in this beta feature: an organization that Anthropic has limited to billing customers can't pay for requests itself.